Some of the most popular agent skills on the skills.sh registry come from people who are not developers. That observation was the biggest surprise reported by the person who built the registry, when Anthropic asked him about what people were making with skills. He is Andrew Qu, Chief of Software at Vercel, the platform developers use to build and deploy web applications and agents. His registry, skills.sh, sits on top of the open Skills spec that Anthropic published.